**What works in Claude Desktop on a virtual desktop that can't host another VM**

Cowork and WSL sessions each run a virtual machine, so on a Windows virtual desktop (VDI) they depend on the desktop being able to host one. Other parts of Claude Desktop have no such dependency: the app installs and launches, and the Code tab (Claude Code in the desktop app) runs SSH, cloud and local sessions. The capability that separates the two groups is nested virtualization.